**Decision guide: does the Meltwater plugin for Claude fit the job?**

*Is there an active Meltwater subscription?* This question comes first, because the Meltwater plugin requires one. The plugin appears on the Claude marketplace at claude.com/marketplace/plugins/meltwater, where it is presented as a way to search and analyze billions of news articles and social posts.

*Does the work involve news or social coverage?* The marketplace listing says that the plugin's Meltwater MCP server lets a user search news articles and social posts numbering in the billions, and retrieve live metrics, trends and sentiment. It also says that the server generates Boolean queries, meaning search expressions built with logical operators. Three of the server's tools carry the unified retrieval prefix: `unified_retrieval_document_retrieval_tool`, `unified_retrieval_statistics_retrieval_tool` and `unified_retrieval_query_gen_tool`.

*Are there saved searches to look after?* Managing saved searches is another capability that the listing claims. The server has six listening tools: `listening_create_search`, `listening_get_search`, `listening_update_search`, `listening_delete_search`, `listening_list_searches` and `listening_list_filter_sets`. One further tool, `explore_plus_list_searches`, sits outside both prefixed groups and brings the total to ten.

*How will requests be made?* By the listing's account, searching, retrieving metrics, generating queries and managing saved searches all happen through natural language. A subscriber who wants to ask for coverage or sentiment in plain words is asking for what the listing describes.